Three different closing numbers are possible after tuning a Claude-powered app against an eval. One developer reports a whole-set delta marked **directional**, because the cases were never divided. Another runs a held-back test slice at the very end on just the baseline and the winning version, having chosen the optional three-way split. The typical developer quotes the gap in test score between baseline and winner. In eval hill-climbing, the deciding factor among these is the split.